**I edited the egress rule file on a Claude Code runner VM. I just `systemctl restart` the unit to pick it up, correct?**

No, use reload. On a self-hosted runner's Linux VM behind the self-hosted Agent Proxy (public beta), apply changes to `/etc/claude-runner-egress.nft` with:

```bash
sudo systemctl reload claude-runner-egress
```

Stopping or restarting `claude-runner-egress`, the systemd unit that loads the nftables rule, stops the runner. If that happens, replace the VM. A reload has one effect to remember: it closes direct Anthropic API access that you opened with `nft add element`. Runners that register directly need an `elements = { <api-range> }` line in the file's `direct_api` set to keep that access.